To lower the risk from credentials that reach the Claude Admin API's beta IP allowlist endpoints, store fewer keys and restrict who has them. Keys should live in a secrets manager and be removed when they fall out of use; older Console Admin API keys that predate your use of this API count too. A Claude Enterprise tool that audits the list without changing it should receive the `read:ip_allowlist` scope. If an automated job in a Claude Console organization runs on a platform with an identity provider, it can avoid a stored key by using a short-lived WIF token.